**Images and documents share one source shape in the Claude Files API (Python)**

The Claude Files API stores a file once and returns an ID that Messages API requests can refer to. It is out of beta: with the Anthropic Python SDK 0.124.0 or later, `client.files` works with no beta header. It is not available on Amazon Bedrock or Google Vertex AI.

A message's content is a list of content blocks. When a block points at an uploaded file, its `source` is always `{"type": "file", "file_id": ...}`. The kind of file is expressed one level up, in the block's own `type`. A picture such as a PNG goes in an `"image"` block, while a PDF or text document goes in a `"document"` block.

This request uploads a photo and pairs it with a question in a text block:

```python
import anthropic

client = anthropic.Anthropic()

image_file = client.files.upload(
    file=("photo.png", open("photo.png", "rb"), "image/png"),
)

response = client.messages.create(
    model="claude-opus-5-6",
    max_tokens=16000,
    messages=[{
        "role": "user",
        "content": [
            {"type": "text", "text": "What's in this image?"},
            {
                "type": "image",
                "source": {"type": "file", "file_id": image_file.id}
            }
        ]
    }],
)

text = next((b.text for b in response.content if b.type == "text"), "")
print(text)
```

For an uploaded PDF held in a variable named `uploaded`, the second block would become `{"type": "document", "source": {"type": "file", "file_id": uploaded.id}}`. The inner dictionary keeps the same two keys.

The response is also a list of typed blocks. The `next(...)` expression walks `response.content`, keeps only the blocks whose `type` is `"text"`, and returns the text of the first one. Its second argument, `""`, is what comes back if the response contains no text block at all.